An application still running on Claude Opus 4.5 or Claude Haiku 4.5 gets reasoning between tool calls under one combination only. It has to use extended thinking, which is deprecated, and it has to opt in to a beta, because interleaving under extended thinking requires one. On the Messages API the beta for interleaved thinking is enabled by this header:

```text
interleaved-thinking-2025-05-14
```